The eval-audit-and-sweep skill in Anthropic's Picking the Right Model workshop ships a fixed, difficulty-stratified list of 20 tau2-bench airline tasks, and it also gives a procedure for a user who wants to regenerate that list. First, Haiku with thinking off is run on all 50 airline tasks a few times (the sweep's Haiku model is `claude-haiku-4-5`). Next, the tasks are placed in buckets according to how many times each one passed. Finally, tasks are sampled across the buckets.